**I log every message my Agent SDK query yields. When I run `/context` I see the report, but nothing showing how the tokens got counted. Is my logger dropping something?**

Your logger isn't missing those messages, because they are never emitted. Claude Code works out the `/context` report by making token-counting API requests, and those requests don't show up in the Agent SDK message stream. What the TypeScript Agent SDK gives you is the outcome: an `SDKAssistantMessage` whose `context_usage` property holds the structured report, typed `SDKContextUsage` (exported in v0.3.232 and later).